Resetting the shell session takes priority over running a command in code that handles the Claude API's bash tool. The handler's first check is whether Claude wants a fresh session, in which case it resets and answers with a confirmation string. Only when no reset is requested does it execute the shell text, in an isolated environment because that text is untrusted model output, and send back combined stdout + stderr. These two cases appear in `tool_use.input` as `{"restart": true}` and `{"command": "<string>"}`.